Logs from a ski-resort trail assistant show something odd: one accelerated Claude call that hit a rate limit produced three HTTP attempts, though nobody on the team wrote a retry loop.

The Anthropic SDK did that. When a fast mode request (`speed: "fast"`) receives a `429` rate limit error, the SDK retries it automatically, up to two times by default. The count is configurable, and the option's name depends on the language:

| Language | Option |
| --- | --- |
| Python | `max_retries` |
| TypeScript, PHP | `maxRetries` |
| Java | `.maxRetries()` |
| C# | `MaxRetries` |
| Go | `option.WithMaxRetries()` |
| Rust | `.max_retries()` |

If the resort's Python service can tolerate more attempts, it raises the number for that call:

```python
client = anthropic.Anthropic()

response = client.with_options(max_retries=4).messages.create(
    model="claude-opus-5-5",
    max_tokens=1024,
    speed="fast",
    messages=[{"role": "user", "content": "Suggest an easy morning route"}],
)
```